Manual captions in a Zoom meeting are typed by someone the host assigns, and a Windows Meeting SDK application learns about them through three events. Being assigned to send captions triggers `onAssignedToSendCC(bool bAssigned)`. An arriving manual caption triggers `onClosedCaptionMsgReceived(const zchar_t* ccMsg, unsigned int sender_id, time_t time)`, which carries the message, a sender ID and a time. A change in manual caption status triggers `onManualCaptionStatusChanged(bool bEnabled)`. The Zoom plugin's captions guide shows all three as overrides of `IClosedCaptionControllerEvent`.